**Q: I already have a regular `claude` session going. Do I have to restart the task to get it into agent view?**

No restart is needed, and Claude Code offers two ways to move it. Run `/bg` inside the session, or press `←` on an empty prompt, which backgrounds the session and opens agent view in one step. Either way the session keeps running and appears as a row next to the ones you dispatched from agent view, the research preview screen for background sessions that `claude agents` opens.

The two methods differ in a fresh session that has no messages yet. There, `/bg` asks you to send a message first, while `←` works right away.